**Selecting a paragraph or shift-clicking with Claude's browser use tool**

Selecting a whole line or paragraph on a webpage typically takes three left-clicks, which the Claude API's browser use toolset (`browser_toolset_20260801`) provides as `triple_click`. Holding keys while clicking needs no separate member: the chord, for example `"ctrl+shift"` or `"shift"`, goes in the optional `modifiers` parameter. The place to click can be a coordinate or a referenced element, passed in `target` as a `Target`, and `tab_id` may be left out. The same three parameters apply to `left_click`, `right_click`, `middle_click` and `double_click`, and your application's executor performs each click.